One small agency builds museum-guide chatbots, and each client buys Claude through a different cloud. Visitor conversations run long and replies begin more slowly near the end of a tour. The lead developer wants a single fix that every deployment can use.

Message threads suit this. A thread holds the conversation on the server for a short time, so later requests send only new messages, and time to first token stays lower and steadier as the conversation grows.

The feature is available in beta through the Messages API on four platforms:

- the Claude API
- Claude Platform on AWS
- Claude Models on Google Cloud (Anthropic managed)
- Microsoft Foundry

A client on any of these, using a supported model such as `claude-opus-5-5`, can adopt it. The request needs the `thread` parameter and the beta header `message-threads-2026-08-12`. The status is beta on all four platforms.